`/seo-audit`, the search engine optimization skill in Anthropic's Marketing plugin from the GitHub repository anthropics/knowledge-work-plugins, includes intent classification among the things it assesses for each keyword opportunity. Under that heading, a keyword's search intent is assigned to one of four types: informational, navigational, commercial or transactional. The classification happens in the skill's keyword research step.